**Our team prefers typed objects to loose strings. Is there a class for handing an agent to a Claude Managed Agents session in PHP?**

Yes, it's `BetaManagedAgentsAgentParams`. Build it with `::with()` and supply both the agent's ID and its version, then use the result as the `agent:` argument of `$client->beta->sessions->create`:

```php
BetaManagedAgentsAgentParams::with(id: $agent->id, version: $agent->version)
```

Here `$agent` is what `$client->beta->agents->create()` returned. The lighter alternative is `agent: $agent->id`, which passes only the ID. Both forms refer to an agent that must already exist. Use Anthropic PHP SDK 1.0.0 or later for this style of call, since earlier versions require a `type:` argument on most `::with()` calls.